"Extracting structured JSON using Claude and tool use" is a Claude Cookbook recipe published on April 3, 2024. Written in Python with the `anthropic` SDK, it shows how to get structured JSON from Claude by defining a custom tool. The tool's `input_schema`, a description of the fields and types that the tool accepts, spells out the JSON shape wanted. Claude fills in those fields when it calls the tool. The recipe applies this technique to tasks such as summarization, entity extraction and sentiment analysis, using the model `claude-haiku-5-5`.